A platform engineer wants new hires to install one starter bundle that includes a skill already defined by another plugin in the team's Claude Code marketplace. So far he has copied the skill folder by hand before each release.

A meta-plugin, one that gathers skills from other plugins, can link to the sibling's skill instead. From inside the meta-plugin's directory he runs:

```bash
ln -s ../../shared-plugin/skills/foo ./skills/foo
```

Because the target sits elsewhere in the same marketplace, Claude Code dereferences the link when it caches the plugin and copies the skill's content in its place. On Windows, he creates the link with `mklink /D` from an elevated Command Prompt, or enables Developer Mode. The link is skipped if the plugin is installed from a local path or from a `command` source in the default `copy` mode.